When does summarization of old context actually begin in a long Claude API chat? The deciding quantity is the number of input tokens, and the default threshold is 150K. A research assistant that has exchanged only a few short messages stays below it, while one whose history has piled up to that size gets its earlier context summarized server-side without further action from the application. That threshold is the compaction trigger. It matters only after compaction has been turned on, and compaction is a beta feature for Fable / Mythos 5/5.1/5.2, Opus 4.6+ and Sonnet 4.6+.